Elena is debugging an integration by reading an exported Claude conversation. A long tool output stops partway, and the arguments of one tool call end abruptly too.

The Get chat messages endpoint of the Claude Compliance API, `GET /v1/compliance/apps/chats/{claude_chat_id}/messages`, shortens long tool content by default. `tool_result_max_chars` caps the characters in each tool-result text item, and `tool_use_input_max_chars` caps the JSON-encoded input in each `tool_use` block. Both default to 10000. When content is longer than the cap, it is shortened and the block's `truncated` field is set, so Elena can check that field to confirm the cause.

Passing -1 disables the limit and requests full content, subject to any server-side maximum the endpoint enforces:

```
GET /v1/compliance/apps/chats/claude_chat_abc123/messages?tool_result_max_chars=-1&tool_use_input_max_chars=-1
```